A new Cowork task can reuse the cached instructions that all tasks have in common, because Claude Desktop keeps them separate from the instructions that belong to a single task. Third-party (3P) deployments on Bedrock, Vertex AI, Foundry or a gateway gained this with version 18.19841.1 on 2026-12-01, as an improvement to prompt caching.